Lex from SigmaStudioz is the maker of a Claude marketplace plugin that contains a single skill. That skill is named `what-if-the-refiner-built-this`, and it is the only item shown under the listing's "What's included" heading. The plugin that packages it is titled "What If the Refiner Built This", and its page is found at claude.com/marketplace/plugins/what-if-the-refiner-built-this.